**How is data from Claude Enterprise in-app surveys handled with respect to encryption keys, retention, and Anthropic's access?**

As of Anthropic's October 28, 2026 announcement, in-app surveys can be enabled for organizations that use customer-managed encryption keys. Retention depends on how the organization is set up: where an organization sets one retention period for all data, surveys and their responses are deleted on that schedule. On access, Anthropic says in-app surveys are treated as the customer's data, so Anthropic accesses them only as necessary to operate the service. In-app surveys are the Claude Enterprise feature that collects members' feedback through a short card shown after a reply.